**Q: Am I right that in the claude-md-improver templates, our team's "use this rather than that" coding preferences go under Code Style, while env vars get their own section of CLAUDE.md?**

Yes on both counts. The claude-md-improver skill belongs to the claude-md-management plugin in Anthropic's claude-plugins-official repository. In its templates, the Code Style section of a CLAUDE.md file documents project-specific coding conventions, and one placeholder is reserved for a preference over an alternative. The Environment section lists required environment variables, each with its purpose, and then the setup steps:

```markdown
## Code Style

- <convention>
- <convention>
- <preference over alternative>
```

```markdown
## Environment

Required:
- `<VAR_NAME>` - <purpose>
- `<VAR_NAME>` - <purpose>

Setup:
- <setup step>
```